# Questions and Answers on the Claude Partner Portal, the Powered by Claude Directory and Plugins

**Who is the Claude Partner Portal for?**
It serves partners that are already working with Anthropic. Anthropic's partners page introduces it with the question "Already working with Anthropic?" and invites those partners to log in.

**What does a partner find after logging in to the Partner Portal?**
The portal gives access to three kinds of material: resources, templates and playbooks.

**What is the Powered by Claude directory?**
It is a list of businesses that use Claude in building product experiences for their own customers. Anthropic characterizes those experiences as better, faster, and safer.

**How does the directory differ from the portal?**
The Partner Portal is something existing partners log in to for working materials. The Powered by Claude directory is a listing that shows which businesses build with Claude.

**What do plugins do for Claude?**
According to Anthropic, plugins allow Claude to work with the tools, databases, and applications that a user has, and to return more relevant responses.

**What technology is behind the plugins?**
They are powered by the Model Context Protocol, known by the abbreviation MCP.

**Is there more than one plugin?**
Yes. Anthropic's partners page tells users to choose from a variety of plugins.